To save storage, the developer of a red-team exercise log strips blank-looking pieces from each model reply before saving it. She also plans to rerun old sessions through a different company account. Both habits need a second look on Claude Mythos 5.2.

The pieces in question are `thinking` blocks, which carry the model's reasoning. With Claude Mythos 5.2, the application passes them back unchanged on every turn, and that includes the empty ones. The cleanup step has to leave them alone.

Account choice matters as well. The API drops Claude Mythos 5.2 thinking blocks that a different account produced. A stored session should therefore be replayed through the account that produced it, or through an account linked to that one. Sending it through an unrelated account means the conversation continues without those blocks.